**How to triage four Claude Code messages on a help desk**

Use these steps when a developer forwards a Claude Code error from the CLI, the Desktop app or a cloud session.

**Step 1: Handle the ticket with a deadline first.** A report of `Claude Code couldn't read <path>, which another account owns` is time-sensitive, because the retention sweep will delete the file that Claude Code moved. Ask the developer for the path printed after `It moved the file to`, have them read that path with `sudo`, and have them save a copy of the parts they want.

**Step 2: Route unreadable policy to the administrator.** The message `Your organization's policy could not be read, so this session cannot run a turn.` blocks the session from running a turn. Send the error text to the organization's administrator.

**Step 3: Rule out a proxy assumption.** A developer may expect that the `ALL_PROXY` variable covers the loading of organization settings. It doesn't, and the product says so directly: `Claude Code does not use ALL_PROXY to load your organization's settings`.

**Step 4: Check how a claude.ai connector was entered.** The message `To allow a claude.ai connector, enter its address as serverUrl` is about the matching of `serverName` entries. The field that allows such a connector is `serverUrl`, and its value is the connector's address.